**How can I swap forty old turns for a short recap while staying on message threads?**

You can't edit the existing thread. Message threads (Messages API beta, header `message-threads-2026-08-12`) are append-only and don't support compaction. Start a new thread instead: write the summary in your own code, then send it as an ordinary message in a new create request, with `system` and `tools`. The relevant fields of a Python request body:

```python
fields = {
    "system": system,
    "tools": tools,
    "messages": [{"role": "user", "content": summary}],
    "thread": {"type": "create"},
}
```

Here `system`, `tools` and `summary` are your own values. Later turns continue from the new response's `id`. Don't set the `compaction` parameter, because it returns a 400 on a request with `thread`.